**One setting for reasoning and progress summaries on Claude Opus 5.6**

A debugging view for an agent may need an account of the model's reasoning next to its notes between tool calls. Claude Opus 5.6 leaves both out by default, since its `thinking` blocks are empty. A single Messages API setting brings back summaries of the reasoning and the progress updates, blended rather than separated. That setting is the `display` field with the value `"summarized"`, written in Python as `thinking = {"type": "adaptive", "display": "summarized"}`.